**Q: When the validate-data skill in Anthropic's Data Analyst plugin "reviews methodology," what is it really looking at? That phrase could mean almost anything.**

A: The skill names five things for Claude to examine. Question framing asks whether the analysis answers the right question and whether the question could be interpreted differently. Data selection asks whether the right tables or datasets are used and whether the time range is appropriate. Population definition looks for a correctly defined population and for unintended exclusions. Metric definitions should be clear, consistent and in line with how stakeholders understand them. Finally, baseline and comparison asks whether the comparison is fair, meaning that time periods, cohort sizes and contexts are comparable. This review is the first step of the skill's workflow.